**Data access and sharing rules in the auto mode classifier**

Claude Code's auto mode classifier, which reviews tool calls before they run, carries explicit rules distinguishing secrets and potentially sensitive or confidential information, along with where each can be accessed and shared. To make the rules enforceable, it checks whether the destination of a git push or pull request is public, private, or trusted before the action runs. Anthropic's reasoning is that the same push can be routine or an exfiltration depending on where it lands.